**How to create a Claude workspace and send a US-only request from Python**

This procedure covers the first-party Claude API. It sets workspace geo, which governs where data rests and where endpoint processing happens, and then uses inference geo, which governs where the model runs.

1. Open `platform.claude.com/settings/workspaces` in the Claude Console.
2. Click **Create workspace**. The page `platform.claude.com/settings/workspaces/new` opens.
3. Fill in a name and check the **Workspace geo** field. Only `"us"` is offered today.
4. Click **Create workspace**. The workspace geo is now permanent, because it can't be changed once the workspace exists.

Creating the workspace doesn't settle where inference runs, since the two geos are independent. To keep one Messages API request on US infrastructure, pass `inference_geo` with the Anthropic Python SDK:

```python
client = anthropic.Anthropic()

response = client.messages.create(
    model="claude-opus-5-6",
    max_tokens=1024,
    inference_geo="us",
    messages=[{"role": "user", "content": "Draft a release note for version 2."}],
)
print(response.usage.inference_geo)
```

Check two things before shipping this call. The first is the model: `inference_geo` works on Claude 4.6 and later, which includes Claude Opus 5.6. An earlier model rejects a request carrying the parameter with a 400 error, and such models stay on standard pricing. The second is cost: on Claude 4.6 and later, `"us"` bills at 1.1x the standard rate for input tokens, output tokens, cache writes and cache reads alike. Choosing `"global"` bills at the standard rate.